**Q: How do I keep off-task stuff out of a non-promptable Claude tutoring widget without running every check through my main model?**

Use a lightweight model as a screen. In a non-promptable offering on Claude Platform, one guardrail that keeps limits working is to check both directions: what end customers send and what Claude returns. Anything outside the task gets declined. For an algebra tutoring widget, a request to write a cover letter would be turned away, and so would a reply from Claude that drifted off algebra. Anthropic's guide "Mitigate jailbreaks and prompt injections" shows how to check what end customers send, which covers the request half of the screening.